# Worked example: employee-ID usernames on a Claude Enterprise plan

Suppose a company on a Claude Enterprise plan provisions seats from Microsoft Entra ID through SCIM and signs people in through single sign-on (SSO). One user's profile shows:

```
userPrincipalName   e10482@example.com
mail                dana.ruiz@example.com
```

Entra keeps several email-like attributes whose values can differ. `userPrincipalName` is the default SCIM `userName` mapping and may be in employee ID format, as it is here. `mail` is the standard email and is commonly used by the OIDC or SAML email claim. `proxyAddresses` (the Exchange / M365 primary address) and `otherMails` (alternative contact emails, possibly aliases or secondary addresses) can hold other values again.

**Scope.** The admin finds that nearly every seat was provisioned with the employee-ID form while SSO sends `mail`. A pattern across most or all people means a systemic problem in the SCIM attribute mapping. With just one or two affected people, the admin would have inspected their Entra profiles instead.

**Fix.** Since `userPrincipalName` is not a real email, SCIM should use `mail`. Under Enterprise applications, the admin opens the Claude app with a Provisioning section (not the SSO/OIDC app), goes to Provisioning → Edit provisioning → Attribute mappings, and sets the Source attribute of `emails[type eq "work"].value` to `mail`. After reviewing the `userName` mapping, the admin saves. The SSO email claim gets checked too, because handling only one side is a common mistake.

**Sync.** The next incremental sync leaves the emails unchanged, as expected after a mapping change. The admin clicks Restart provisioning on the Provisioning overview page, waits for completion, and sees the corrected addresses in the provisioning logs.